**Q: I keep my company's books in Digits. Is there some way to hook that up to Claude so I'm not copying numbers back and forth?**

There is a Digits listing in the Claude plugin marketplace, at claude.com/marketplace/plugins/digits. Its tagline is "Track and analyze your finances with Digits," and the listing says the plugin turns your Digits financials into a live data feed for Claude. In practice that means Claude works from the financial data in your Digits account as a feed, which is what the listing offers for tracking and analysis. The page has an "Add to Claude" button for installing it.